**Am I right that Anthropic's Founder's Playbook sees lock-in as something that grows with time in use?**

Yes. According to "The Founder's Playbook: Building an AI-Native Startup," workflow lock-in, meaning the difficulty of leaving a product, deepens the longer users run that product inside their daily operations. Over that time they build automations on top of it, train people to use it, and connect it to their data sources and other tools. Their prompts, their refined workflows and their standardized outputs all come to be shaped around what the product does and how it does it.

Once a customer reaches that point, the guide says, switching stops being a product decision and becomes a full-scale operational project.